**One hard-coded discount for three models**

A beekeeping-advice app sends the same long hive manual with every question and runs a big overnight job that summarizes inspection logs. Its developer forecasts spending by knocking a single guessed percentage off the bill for each Claude model she tries, and the totals never match.

Exact figures are on the Claude Platform Pricing page, https://platform.claude.com/docs/en/about-claude/pricing. It is the full price list, and it includes batch discounts and prompt caching rates.

One percentage fails because the price of a cache read differs by model. On Claude Fable 5, a read costs $1 per million tokens, which is 10% of its $10 input price. On Claude Fable 5.2 the share is 2.5%, and on Claude Opus 5.6 it is 5%. Batch API requests are 50% off. She copies each model's own rates into her forecast.